A travel-itinerary builder stops listening too early. Its Python loop quits the first time the Claude Managed Agents session goes idle, and some trips are left unplanned because the agent was only waiting for the app to respond.

An idle session is not always a finished one. The `session.status_idle` event has a `stop_reason`, and when `stop_reason.type` is `requires_action` the session is waiting on the client, so the loop must keep streaming. The loop breaks on an idle event with any other stop reason, and it breaks on `session.status_terminated`. In the Anthropic Python SDK:

```python
with client.beta.sessions.events.stream(session_id=session.id) as stream:
    for event in stream:
        if event.type == "session.status_idle":
            if event.stop_reason.type != "requires_action":
                break
        elif event.type == "session.status_terminated":
            break
```

The app's other event branches, such as those answering tool calls, belong in the same loop.